**`toolUseId` matching in MCP Sampling**

`toolUseId` ties a tool result to the tool call it answers in Model Context Protocol (MCP) Sampling, the feature for server-requested LLM completions, deprecated as of `2026-07-28`. When a result has `stopReason: "toolUse"`, meaning the model wants to use tools, the server MUST respond to each `ToolUseContent` item with a `ToolResultContent` item whose `toolUseId` matches. This call:

```json
{
  "type": "tool_use",
  "id": "call_abc123",
  "name": "get_weather",
  "input": { "city": "Paris" }
}
```

is answered by:

```json
{
  "type": "tool_result",
  "toolUseId": "call_abc123",
  "content": [
    { "type": "text", "text": "Weather in Paris: 18°C, partly cloudy" }
  ]
}
```